**The AI steering committee in Anthropic's retail guide**

An AI steering committee, as described in Anthropic's Enterprise AI Transformation Guide for Retail, represents critical business functions and decision-making authority. The guide says it should include the CEO or another C-suite sponsor who can remove organizational obstacles, functional leaders who understand operational realities, technology executives who grasp implementation requirements, finance representatives who track ROI and manage budgets, and legal or compliance leaders who can establish governance frameworks.